**Q: We run on Claude Platform on AWS. Do I retrieve a skill with the same Bearer-key curl command as on api.anthropic.com?**

The AWS version looks different. It targets a regional host and signs the request with SigV4 (AWS Signature Version 4) using your AWS credentials:

```bash
curl https://aws-external-anthropic.$AWS_REGION.api.aws/v1/skills/$SKILL_ID \
    -H 'anthropic-version: 2026-10-21' \
    --aws-sigv4 "aws:amz:$AWS_REGION:aws-external-anthropic" \
    --user "$AWS_ACCESS_KEY_ID:$AWS_SECRET_ACCESS_KEY" \
    -H "x-amz-security-token: $AWS_SESSION_TOKEN" \
    -H "anthropic-workspace-id: $ANTHROPIC_AWS_WORKSPACE_ID"
```

`$AWS_REGION` appears twice, in the hostname and in the signing string, whose service name is `aws-external-anthropic`. The access key and secret go in `--user`, the session token in `x-amz-security-token`, and the workspace in `anthropic-workspace-id`. The Get Skill path itself stays `/v1/skills/$SKILL_ID`.